**Q: We never enabled web search, so Claude has no way to open web pages in our Claude for Government tenant. Is that a safe assumption?**

No. Searching and fetching are separate settings with opposite defaults. **Web search** starts off, but **Web fetch**, which lets Claude fetch web pages, starts on. Both apply to Claude Desktop and Claude Code. Leaving search disabled therefore does not disable fetching. To stop Claude from fetching pages, turn off **Web fetch** under **Integrations** on the admin portal's **Config** page. To keep fetching but add a check, turn on **Require approval for each fetch**, which is off by default.